Sam enabled the experimental Code Mode for sandboxed Code sessions in Claude Desktop on 3P by setting `codeModeWithSandboxEnabled` to `true`, but his team still cannot switch it on.

Several conditions keep Code Mode off regardless of that key. It stays off if the administrator sets `allowedWorkspaceFolders`, limits built-in tools, or connects through a gateway, a proxy or the Claude API. Sam confirms that none of these describes his deployment.

The remaining cause is Claude Code's managed settings, which can require a sandbox too, on the device or on an SSH host. Each file or profile that requires one must set `allowCodeMode` to `true` under `sandbox`. Sam adds it to the laptop profile and to the build server's file, knowing that Claude's scripts will then run outside the sandbox and could act with the user's full access if Claude is misled.